Suppose an author publishes a Claude Code plugin called `deploy-helper` in their own marketplace, the catalog file that lists it, hosted on GitHub at `your-org/your-marketplace`. A user gets it in two shell steps. The marketplace is added first, a one-time step that takes the GitHub `owner/repo` shorthand shown here and also accepts a URL or a path. The plugin is then installed by its name joined to the marketplace name with `@`.

```bash
claude plugin marketplace add your-org/your-marketplace
claude plugin install deploy-helper@your-marketplace
```